Dataiku Headless, a plugin by Dataiku in the Claude plugin marketplace, connects an agent to Dataiku. According to its listing, the agent can then inspect five kinds of things: projects, datasets, recipes, ML and agents. The inspection is done with typed MCP tools, MCP being the Model Context Protocol through which agents call external tools.